**Looking up an existing Claude user profile and reusing it**

*Do I have to create a new profile before each request in Java, or can I fetch ones I made earlier?*

You can fetch them. The Anthropic Java SDK exposes user profiles as a service on the client with three calls:

```java
client.userProfiles().create(...)
client.userProfiles().retrieve(id)
client.userProfiles().list()
```

Use `create(...)` for a new profile, `retrieve(id)` for one whose id you know, and `list()` to see the profiles. To tie a message request to a profile, pass the returned profile id on the `MessageCreateParams` builder:

```java
.userProfileId(id)
```

User profiles are a non-beta feature, so import `MessageCreateParams` from `com.anthropic.models.messages` and send the request with `client.messages()`.